Tomás runs workplace systems for a logistics firm that has just opened another office. He wants to see which sites are already registered and then register the new one. Both steps use one path in the Zoom Rooms API, according to the `rooms.md` reference in the Zoom plugin of the anthropics/knowledge-work-plugins repository.

```
GET  https://api.zoom.us/v2/rooms/locations
POST https://api.zoom.us/v2/rooms/locations
```

The `GET` request lists Zoom Room locations and carries the operation ID `listZRLocations`. The `POST` request adds a location and carries the operation ID `addAZRLocation`. Since the path is identical, the HTTP method decides whether Tomás is reading the list or adding to it. Both belong to the Zoom Rooms Location tag, and their exact scopes should be checked on the Zoom API Hub operation pages.